An operations director at a solar panel installer is deciding which departments should try a tool for handling WhatsApp conversations from Claude. The company has people in finance, field installation, sales and customer support, and he wants to start with the groups it was meant for.

IniTech Software (TimelinesAI) states the audience of its Business API Inbox for WhatsApp plugin directly: "For sales and support teams." The plugin's actions match that work. It lets a user manage a TimelinesAI WhatsApp Business API inbox from Claude by finding the chats that need a reply, then replying, sending approved templates, labelling, assigning and closing chats.

The director therefore begins with the salespeople who answer quote requests and the support staff who handle customer questions. He first confirms that the company has a WhatsApp Business API number connected to TimelinesAI, which the plugin requires.